**Q: I assumed Claude reads my tool's function code to work out how to use it. It keeps calling the wrong tool, so should I add comments to the function?**

Comments in the function won't help, because Claude never receives that function. In tool use with the Claude Messages API, Claude sees only two things about a tool: the tool definition you send (the JSON block that tells Claude the tool exists) and the results your code returns.

The definition is therefore the first place to look when Claude misuses a tool. Typical symptoms are calling the wrong tool, making three tool calls for one fact, or passing `0142` where your code wants the full job number `MEG-2026-0142`. Check the definition's description, parameter schema and examples before you touch the function itself.